A script that reads only `result` from the `json` output of `claude -p` (Claude Code's non-interactive mode) sees just the final turn's text whenever background work has started another turn. The answers given before that turn are reported separately from Claude Code v2.1.353 onward, as strings ordered from oldest to newest. The field is absent unless Claude answered in an earlier turn, and its name is `earlier_results`.